# Connector and tool names in Claude Code usage telemetry

Claude Code's usage telemetry in Claude Desktop on third-party (3P) represents each connector's name, each connector's address, and each tool's name as a hash. Hashing of connector and tool names in the Claude tab requires Claude Desktop 18.19841.1 or later. The hash has a limit: anyone who guesses a name or an address can match the guess to its hash. Claude Code can also send names without hashing in two cases, when Anthropic lists the connector publicly and when a user runs a slash command that the connector provides.